What extra permission does it take to put new code into Claude's Slack sessions? A developer at a veterinary clinic chain asks this while writing a job that installs an appointment-reminder add-on, expecting a second gate.

With the Claude Tag API (beta, Claude Enterprise organizations only), an Enterprise Admin API key with `write:claude_tag` is enough to add a plugin to a Claude Tag Bundle, which gives Claude tools in attached Slack channels and workspaces. In the Python SDK:

```python
client = anthropic.Anthropic()

result = client.beta.organization.claude_tag.bundles.plugins.update(
    "capp_011CZkZjLP1cWxj5EtMmdgbq",
    plugin_ids=["plugin_01Hq3vX8kZcN2mB7pR4tY9wL", "plugin_01Mr2wP7sU3aJ8vX5cY6nS9t"],
)
```

Here the first ID was already in the Bundle and the second is new. The update replaces the whole list, removing anything left out. Once added, the plugin's hooks and MCP servers run in sessions that use the Bundle, so the clinic should limit who holds this key. The plugin must still meet the conditions for adding plugins, and organizations with restricted changes can be unable to add any.